An IT administrator at a logistics firm is asked to hook the help desk's new assistant up to company systems, and he wants a short checklist of which kinds matter. The assistant is Anthropic's Customer Support plugin, designed primarily for Cowork, Anthropic's agentic desktop application, and also usable in Claude Code.

Its configuration guidance names four additional data sources, all connected through Claude settings:

1. A support platform, meaning the ticketing system
2. A knowledge base, meaning the wiki
3. A project tracker, meaning the issue tracker
4. A CRM

The plugin already works out of the box with its included MCP connections, so these four are recommended for the richest experience. If his firm skips them, the plugin asks agents to provide context manually.